**Q: We used the Clinical Trial Protocol skill from anthropics/healthcare to draft a protocol for a drug. My understanding is that the FDA meeting it tells us to hold is a Pre-IND, and that Q-Submissions are for devices. Correct?**

That is correct. According to the skill's README, an FDA Pre-Submission meeting is required before proceeding with a clinical study, and its form depends on the intervention. For drugs it is a Pre-IND meeting, and for medical devices it is a Q-Submission. The split matches the two pathways that the skill supports: IND for drugs and IDE for devices. The README also says that a generated protocol does not substitute for this meeting, which is one of five requirements it lists before a study proceeds.